**Q: Where do I control the size and layout of the video area when a Zoom meeting is embedded in my page?**

In Component View, the Zoom Meeting SDK mode that embeds a meeting in a DOM element, those settings go in a `customize` object passed to `client.init()`. The Zoom plugin's Embed Meetings guide, in Anthropic's knowledge-work-plugins repository, shows `video` accepting `isResizable`, `viewSizes` (a width and height for `default` and for `ribbon`) and `popper.disableDraggable`. Alongside `video`, the guide sets `activeStateEnabledMode: { enabled: true }` and labels that setting as active speaker view. This sample combines options from the guide's two examples:

```javascript
await client.init({
  zoomAppRoot: document.getElementById('meetingSDKElement'),
  customize: {
    video: {
      isResizable: true,
      viewSizes: {
        default: { width: 1000, height: 600 },
        ribbon: { width: 300, height: 700 }
      },
      popper: { disableDraggable: false }
    },
    activeStateEnabledMode: { enabled: true }
  }
});
```